`config.type` on a Claude Managed Agents environment distinguishes `"cloud"` from `"self_hosted"`. With `"cloud"`, Anthropic runs the container that the agent's tools use. With `"self_hosted"`, tool execution moves to infrastructure you control. Picking `"self_hosted"` does not cut Anthropic out of the data path: tool inputs and outputs continue to pass to its control plane so that the model sees results, and `web_search` and `web_fetch` run on Anthropic's servers under either type.